A note saying that dependent patent claims should be charted is not an acceptable substitute for charting them. Each asserted dependent claim gets its own row or set of rows for its additional limitations, with seven columns: number, verbatim element, accused feature or prior-art disclosure, pin-cited evidence, mapping, state and verified. The link to the parent claim is recorded, and per the skill that sets this rule, a dependent's infringement or invalidity requires the parent's. That skill is `/claim-chart` in Anthropic's litigation-legal plugin, whose Step 4 carries the motto "execute, don't gesture".